Each recipe in a meal planning app reaches the screen through a function call: Claude fills in ingredients and steps as arguments. The app's logging code, though, also grabs Claude's written reply from every response and assumes that one exists.

That assumption needs to go before the app runs on Claude Opus 5.6. An application in which the model answers through a tool has to handle responses with no text. The step belongs to every migration to Claude Opus 5.6, whether the Messages API code ran on an earlier Opus model or on Claude Sonnet 5, 5.5 or 5.6.

The developer changes the logging and display paths so that missing text is treated as a normal case, with the answer read from the tool call. A run against `claude-opus-5-6` in a development environment confirms that nothing crashes or shows an empty bubble.